A Python notebook environment with `anthropic`, `pillow` and `matplotlib` installed, an Anthropic client and the model name claude-fable-5 is the starting point for letting Claude request magnified crops of an image:

```python
%pip install -q anthropic pillow matplotlib

from anthropic import Anthropic
from PIL import Image as PILImage

client = Anthropic()
MODEL = "claude-fable-5"
```

Restarting the kernel after the install may be necessary for updated packages to take effect. These lines come from the setup of the zoom tool notebook in the Claude Cookbook.